A privacy lawyer at a logistics firm has just installed a drafting assistant and has half an hour free. He wants it to learn how his team actually negotiates and writes before he gives it real work.

In Claude for Legal's `privacy-legal` plugin, the first run is the cold-start interview:

```
/privacy-legal:cold-start-interview
```

The interview asks whether the team is a controller or a processor, which regulations actually apply, and what the team will and won't agree to in a DPA (data processing agreement). The plugin then reads three seed documents to learn the team's real positions and house style: the privacy policy, the DPA template and one PIA (privacy impact assessment) the team is happy with. He should have the public privacy policy URL, the standard DPA and a reference PIA ready before starting.